What should happen right after an Owner tries to revoke a leaked setup or connect token on an MCP tunnel in Claude Enterprise? Normally the team continues straight away, even though a connect token may have open connections that haven't ended yet. The exception is repeated failure. Two unsuccessful revoke attempts mean the incident is handled from then on by responding to a compromised MCP tunnel.